**`type: "coordinator"` (Claude Managed Agents multiagent)**

`coordinator` is a `multiagent` type in the beta Create Agent endpoint of Claude Managed Agents (`POST /v1/agents`, header value `managed-agents-2026-04-01`). It makes the session's primary thread orchestrate work by spawning session threads, and each thread runs an agent drawn from the `agents` roster. The roster has 1–20 entries. An entry can be an agent ID string, a versioned reference with `type`, `id` and `version`, or `{"type":"self"}`, which allows recursive self-invocation. Anthropic recommends `multiagent_20261001` instead of this type.

```json
{
  "multiagent": {
    "type": "coordinator",
    "agents": [
      "<first-agent-id>",
      {"type": "agent", "id": "<second-agent-id>", "version": 2},
      {"type": "self"}
    ]
  }
}
```